**Checking Bedrock model access when auto mode never gets a decision**

An account that cannot invoke the classifier model is one thing to rule out when Claude Code runs on Amazon Bedrock and auto mode fails on each retry. Read the model name from the error first. If it is a Mantle model ID, your AWS account team is the contact. If it is a standard Amazon Bedrock model, look at your IAM policy and verify that invoking that model is allowed. The error in question says that the model `is temporarily unavailable, so auto mode cannot determine the safety of` the tool.